A student submits a small fix to one notebook and worries that the automated review will come back with complaints about dozens of old files he never touched. The `model-check` command in the Claude Cookbooks repository, stored in `.claude/commands/model-check.md`, is written to avoid that. Its first instruction to Claude reads: "**IMPORTANT**: Only review the files explicitly listed in the prompt above. Do not search for or review additional files."

The scope of the review is therefore the list of changed files handed to Claude in the prompt. If the student's notebook is the only file on that list, Claude is told to examine the Claude model references in that notebook alone. An outdated model name in some unlisted file falls outside this run.